**Two layers of defense in an agent with async tools**

On the Claude API, an async tool is one whose result can arrive well after its call, and Claude carries on with other work in the meantime. Security for such an agent has two layers, and they differ in strength.

The first layer is enforcement. When a deploy, refund or payment must wait for an approval or a check, the application's own code holds it back. The job cannot go to Claude for two reasons. Claude is still working while the approval call runs, so it can call the risky tool before the approval has passed. And text in another tool's output can resemble the pending call's result, which Claude sometimes accepts as genuine. The API has no way to prevent that confusion, so the application is built on the assumption that it will occasionally happen.

Tool output cannot get past a check written in application code. It can still influence what happens within the check's limits: injected text may change which approved step Claude runs, which listed value it picks, and when.

The second layer, careful handling of text, addresses that remaining exposure with three practices:

1. Regard every tool output as untrusted. That covers a call's first result, its late result, and whatever other tools return while the call is running. Such output travels in `tool_result` blocks, not in `system` prompts or plain user `text` blocks.
2. Have code state where third-party text came from.
3. Escape angle brackets in third-party text, unless Claude must see the text exactly.

These practices reduce the risk and do not eliminate it, which is why the code-level check remains the main safeguard for risky steps.